A freelance developer copies a sample for Zoom Contact Center, and the method call doesn't match the API reference open in another tab. Later an event name he used on one product surface looks different on another. He wonders whether he is misreading something.

These mismatches are known. The Contact Center versioning reference in the partner-built Zoom plugin (Anthropic's knowledge-work-plugins repository) lists four drift patterns. API shapes drift between the docs and generated references. Legacy snippets show old method signatures. Event naming and style differ between product surfaces. Deprecated callbacks are preserved for backward compatibility but replaced in newer signatures.

His copied sample may be a legacy snippet, and the event mismatch fits the third pattern. For defensive design, the same reference advises feature-detecting methods and events before calling them.